**Changing memory, website access, connectors and skills in Claude Science**

Turning memory on or off, adjusting the websites Claude may access, and enabling connectors and skills are all possible whenever you like from Settings in the Claude Science desktop app, the standalone app that has now closed. A user first meets these options right after signing in, when the app walks through them one after another in its setup wizard.